The old release's files, used when rolling back self-hosted Claude Managed Agents, can undo two kinds of change: they can bring back access that you removed, and they can bring back an earlier signing key. With workload authorization grants (beta), whoever holds the signing key can sign as any agent. Repeat both kinds of change in those files before you start the old release.